An engineering lead at a retail company is about to reshape a support bot built from several specialist agents. She wants one number that tells her whether customers are still served as well after each change, and she wonders whether she must build a new test set. The support-desk example in Anthropic's single-agent-loop-kit shows one answer. Its as-tool example run's plan (`examples/support-desk/example-run/as-tool/plan/PLAN.md`, audit date 2026-10-09) chose task completion on `evals/golden.jsonl`, run with `evals/run_eval.py`, as the main metric, because the person running the session asked to reuse the eval already there. At the time of the run, that eval sent 17 tasks end to end through `app.new_conversation`. It graded each on the backend's action log and on what the customer was told. Tags marked each subagent's slice, and t13 to t17 were break checks.